**Decision guide: should this Claude Code task go to a subagent?**

A subagent is a separate Claude instance that Claude Code hands a task to; it has its own context window and reports back only the result. Anthropic's guide to subagents identifies five kinds of work that clearly benefit from delegation, each with a signal to look for.

1. **Does gathering context mean reading dozens of files?** This is a research-heavy task. A subagent explores the codebase and returns a summary, so the main conversation stays clean and receives synthesized findings instead of raw content.
2. **Are the sub-tasks free of dependencies on one another?** Multiple independent tasks, such as fixing errors across several files, suit parallel subagents. Three working simultaneously generally finish in less time.
3. **Must verification happen without the conversation history influencing it?** The work needs a fresh perspective. A subagent doesn't inherit the primary conversation's assumptions, context or blind spots, which yields more objective feedback. The `/clear` command gives a similarly unbiased slate, but the history is lost entirely.
4. **Is a second opinion warranted before committing code?** An independent subagent can verify that the implementation isn't overfitting to tests or missing edge cases, catching issues that familiarity with the code might obscure.
5. **Does the task have sequential stages with clear handoffs?** In a pipeline workflow (design, then implement, then test), each subagent concentrates on its own phase without noise from the others.

The guide also offers a numeric rule of thumb. A task that requires exploring ten or more files, or that involves three or more independent pieces of work, is a strong signal to direct Claude toward subagents.